Wei tests a Claude Code plugin that files support tickets, with stand-in answers in place of the real ticket server. One run scored 0, yet his script, which looks for error messages, found none.

In `claude plugin eval` (Claude Code v2.1.269 or later), those stand-ins are mocks, which answer MCP tool calls during a run. A mock can stop a run through `expect:`, `abort_when`, or the agent-mock call budget. Such a run scores 0 and its `error` stays `null`, which is why Wei's check missed it.

The field to read in the JSON result is `cases[].arms.with[].aborted`. It is present only when a mock stopped the run, and it has `server`, `tool` and `reason`:

```python
import json

result = json.load(open("results.json"))
for case in result["cases"]:
    for run in case["arms"]["with"]:
        if "aborted" in run:
            a = run["aborted"]
            print(case["name"], a["server"], a["tool"], a["reason"])
```